**Same Anthropic package name in every language?**

*Our team wants to try Claude Managed Agents from five different stacks. I figured the SDK package is just called "anthropic" everywhere. True?*

Not quite. Claude Managed Agents (in beta) is called through the Anthropic SDK, and the package name changes with the ecosystem. Python and Ruby use `anthropic`, C# capitalizes it as `Anthropic`, TypeScript uses the scoped name `@anthropic-ai/sdk`, and Go uses a module path ending in `/v2`:

```bash
# Python
pip install anthropic
# TypeScript
npm install @anthropic-ai/sdk
# Go
go get github.com/anthropics/anthropic-sdk-go/v2
# C#
dotnet add package Anthropic
# Ruby
bundle add anthropic
```